A Claude API request that contains `budget_tokens` is using a parameter of extended thinking, a Claude Platform feature. When reviewing such code, keep in mind that this setting has specific requirements that the chosen value must meet. It is one among several parameters that configure extended thinking, and the place to confirm its rules is the extended thinking page on platform.claude.com.